The Framer plugin for Claude is used in three steps. First, the user connects their Framer account. Next, they share a link to a Framer project. Finally, they describe in the chat what they want to build or change. These steps come from the plugin's listing in the Claude marketplace on claude.com.